Two ideas sit on the whiteboard of a parcel locker startup building an MCP gateway: treat every agent token as single-use, and forward the incoming token to the locker-control tool behind the gateway. Both go against how a receiver should handle tokens from self-hosted Claude Managed Agents, where the server signs a short-lived JSON Web Token naming the agent.

Single use breaks normal traffic. One tool listing or tool call can take several requests, and they carry the same token. The gateway should therefore accept a `jti` claim value that it has seen before instead of rejecting the repeat.

Forwarding is also out. Whoever holds the token can act as the agent at its audience until it expires. The gateway should call the locker-control tool, and every other tool, with its own credential and never pass the agent token on.